**Empty queue overnight. How do I know my workers are still alive?**

*With `depth` at 0 on our self-hosted Managed Agents environment, I can't tell a quiet night from a dead fleet.*

Look at `workers_polling` in the response from `GET /v1/environments/{environment_id}/work/stats`, a beta endpoint of Claude Managed Agents. It gives the number of workers that have polled within the past 30 seconds, and it is the field meant for liveness alerts. A value of 0 means no worker polled in that window.

`depth` can't answer the question, since it only counts items waiting to be claimed. The liveness field is named `workersPolling` in the Java and PHP SDKs and `WorkersPolling` in C# and Go.